In the code for a gym class-booking assistant sits a home-made helper that inspects every request path and swaps the address for certain calls. A new maintainer wants to know why it exists and whether it can go.

It exists because Claude Models on Google Cloud (Anthropic managed) has two base URLs. Most endpoints use one that includes the workspace. Three groups of routes leave the workspace out: organization-level routes under `/v1/organizations/`, user profile routes under `/v1/user_profiles`, and routes under `/v1/compliance/`. Those use this URL:

```text
https://claude.googleapis.com/v1/projects/{project}/locations/global/claudeOrganization/invoke
```

The helper can be deleted if the app uses the latest version of the SDK client for this offering, which is in beta. That client picks between the two URLs request by request, provided you haven't set the base URL yourself. Raw HTTP code still has to make the choice.